A history teacher must set an assignment on a topic she has not taught before, for a class with a wide spread of ability. She wants to check where any generated material came from, and to see how each pupil is doing without waiting for term's end.

Dolly, a platform for UK teachers built on Claude, has a feature for each need. Claude-powered agents research a topic before generating an assignment, and they provide sources so that the teacher can verify the content. Differentiated materials, meaning versions pitched at various ability levels, can be created in minutes instead of hours. The system also maintains real-time student reports, based on performance data analyzed by AI.

On Dolly she could check the supplied sources, produce versions for each ability level, and consult the reports as work comes in.